On a Sunday night, an engineering undergraduate with four courses has lost track of which deadlines are close and can't decide what to open first. The whats-due skill in the Studytote plugin for Claude is written for that question. According to the plugin's listing, whats-due shows a student what homework, assignments, quizzes and exams are due soon across all their courses, and what to start first. Because it looks across every course, it suits a student like him whose deadlines come from four different classes. The listing's example requests include "what's due" and "what homework do I have", so asking Claude in words like those is the kind of request the skill is meant for.